**My understanding is that the pdf skill checks box positions before filling even when the coordinates came straight from the PDF's structure, not only when they were estimated by eye. Correct?**

Correct. The pdf skill's FORMS.md, in the anthropics/skills repository, includes the same validation step in Approach A (coordinates from the extracted structure) and Approach B (coordinates estimated from page images). Before filling a non-fillable form, Claude runs the checker on fields.json, the file that lists each field's label box, entry box and text:

```bash
python scripts/check_bounding_boxes.py fields.json
```

The script looks for two problems: bounding boxes that intersect, which would cause overlapping text, and entry boxes that are too small for the font size. Any errors it reports are to be fixed before the form is filled.